The moment a user clicks to enter a video room, the attempt fails. Amara, the on-call engineer for a Mac app built on the Zoom Video SDK, needs to decide where to look first.

The Video SDK macOS runbook, a preflight checklist in the partner-built Zoom plugin for Claude, has a fast decision tree that maps symptoms to causes. Its first line reads: "Join fails immediately -> invalid/expired token or session field mismatch."

That gives Amara two things to inspect. One is the session JWT token, which the backend generates and which may be invalid or expired. The other is the set of session fields, `sessionName`, `userName` and the role type, which the runbook says should be resolved before the join. She should check those values for a mismatch.